**Q: My MCP Standards Track proposal got accepted and the reference implementation works. That means it goes straight to Final, right?**

Not if it changes what peers can observe. SEP-2484, a Final Process proposal for the Model Context Protocol created on 2026-03-27, put a conformance test gate on the `Accepted → Final` step. A Standards Track SEP (an MCP proposal of the Standards Track type) that alters observable protocol behavior stays at `Accepted` until a conformance scenario, meaning a test covering its normative requirements, has been merged into the conformance repository. A structured traceability file has to come with that scenario. The gate does not touch Process SEPs, Informational SEPs, or Standards Track SEPs whose changes are not observable at the protocol level.